Three mistakes are worth avoiding when the egress gateway, the proxy between sandboxes and the internet, is turned on in the Docker Compose stack of self-hosted Claude Managed Agents. Don't write an `egress` section into `compose.config.yaml`, because the gateway's own file, `docker-compose.egress.yml`, already supplies the server's other `egress` settings. Don't forget another Compose file that you rely on: add it to the file list in `.env`. And don't leave the same variable set in your shell, where it overrides `.env`. The variable behind the last two points is `COMPOSE_FILE`.